Support tickets at a code-review startup share a pattern. A first question to the Claude Fable 5 assistant gets an answer even when a safety classifier blocks it, because Opus 4.8 takes over. Pressing "Try again" on the same topic shows only a refusal.

The likely cause is a request built in a different place. Fallback from Claude Fable 5 to Opus 4.8 has to be configured on each API call, and a call without it returns the refusal. Retry buttons, message regeneration and tool-use continuations (the follow-up calls made after a tool runs) often construct their own requests, and each can silently omit the configuration.

The fix is an audit. List every code path that builds a request, including those three, and set the fallback explicitly at every entry point. Having it on the main chat path does nothing for a retry handler that assembles its own call.